**Sorting out three words in a code review**

During review of a board-game rules assistant, one engineer comments on the line that sets the model to `claude-fable-5`: "Is this an alias or a pinned snapshot?" The author doesn't know the difference, and the two start guessing from the shape of the string.

Claude Platform has a page for this question. "Model IDs and versioning", at https://platform.claude.com/docs/en/about-claude/models/model-ids-and-versions, explains how model IDs, aliases, and pinned snapshots work, so the reviewers can read it and settle the thread without inferring rules from a name.

A model ID is the string that identifies a model on a given platform, and it can vary between platforms. Claude Fable 5 is `claude-fable-5` on the Claude API and Microsoft Foundry, `anthropic.claude-fable-5` on Amazon Bedrock, and `global.anthropic.claude-fable-5` on Amazon Bedrock (bedrock-runtime).